An internal tool at a logistics company uses Claude Fable 5 for everything from renaming config keys to auditing a route-optimization algorithm. The audits come back thorough and carefully checked. The renames are slow, because the model reads many files and weighs the change at length before making it.

Both results trace to a high level of effort, the primary control for trading intelligence against latency and cost on Claude Fable 5. Higher effort often produces excellent verification behavior, sophisticated reasoning, and the most rigorous output, which suits the audits. On routine work, the same setting can lead Claude Fable 5 to gather context and deliberate beyond what the task needs.

The developer can split the workload: `high` for the audits, or `xhigh` if they are the most capability-sensitive jobs, and `medium` or `low` for routine edits such as renames.